**Q: Since the Zoom Video SDK secret is a required setting, I figure I should bundle it into my Unity game along with the other config. Is that right?**

No. The Zoom Plugin, a partner-built Claude plugin in anthropics/knowledge-work-plugins, marks `ZOOM_VIDEO_SDK_SECRET` as "Yes (server only)" in its Video SDK Unity reference. The variable is required, but it belongs on the server and not in the Unity app.

Its job is to act as the token signing secret. The Unity app has a different variable, `VIDEO_SDK_TOKEN_ENDPOINT`, which holds the URL it fetches a token from. To find the secret's value for the server, go to Zoom Marketplace -> Video SDK app -> App Credentials.